**Decision guide: using, changing or reporting on launch-your-agent**

launch-your-agent is a Claude Code skill, published in Anthropic's GitHub repository anthropics/launch-your-agent, that guides a technical founder through building an agent on Claude Managed Agents. The right next step depends on what you want to do with it.

**You want to run it as published.** You need Claude Code installed and signed in, plus an Anthropic API key for your own account, which you create during the flow. Clone the repository and start Claude Code inside it:

```bash
git clone https://github.com/anthropics/launch-your-agent.git
cd launch-your-agent
claude
```

Then type `/launch-your-agent`. Claude Code picks up the skills in `.claude/skills/` automatically when it runs in this folder, so there is nothing to install.

**You found a problem and want to report it.** The repository does not accept external issues. Its CONTRIBUTING.md file describes the project as a lightweight-track reference release and says that it is not maintained.

**You wrote an improvement and want it merged.** Pull requests from outside contributors are not accepted either. CONTRIBUTING.md lists issues and pull requests together as the external contributions that the project does not take.

**You want the skill to work differently for your own purposes.** Forking is the route that CONTRIBUTING.md offers. It invites you to fork the repository and adapt it, under the terms of the Apache 2.0 license. A founder who wants to change how the skill's interview runs, for example, would make that edit in a fork rather than submit it to anthropics/launch-your-agent.